"Where do I even get the secret for this?" asks a developer adding meaning-based search to a climbing gym's route descriptions. She has picked `voyage-4` to vectorize the text and has nothing to authenticate with yet.

`voyage-4` is an embedding model, which turns text into numbers for measuring semantic similarity. It comes from Voyage AI by MongoDB, a third-party provider, since Anthropic offers no embedding model. Access to Voyage AI models uses a model API key created in MongoDB Atlas, so an Atlas account is required:

1. Sign up for MongoDB Atlas, or log in.
2. In the Atlas project, select **AI Model APIs** in the navigation bar.
3. Click **Create model API key**.
4. Give the key a name and click **Create**.

For convenience, she can then store the key in an environment variable:

```bash
export VOYAGE_API_KEY="<your model API key>"
```